What the newest `user` message contains decides where a Claude API agent's time marker goes. If the message returns tool results, the last tool result's text is extended with a blank line and then the marker. If it is the opening request, which holds the task, the marker follows the task as a separate text block. The marker in question is the elapsed-time clock, written in whole seconds like `[elapsed 252s]`, from the technique that Anthropic measured on Claude Opus 5.5.